An invoice-billed organization that is interested in volunteering its Claude Code sessions to improve Anthropic's services, including model training, should get in touch with its Anthropic account executive. That contact is how the organization learns whether it is eligible for the Development Partner Program. A zero data retention agreement rules an account out of the program.